To make a Bundle's allow and block rules take effect in a Claude Tag environment that you run on your own, route the sessions' requests through a proxy that applies them. Creating domain entries with the Claude Tag API (beta, Claude Enterprise only) is not sufficient, because requests that bypass the proxy are not subject to them. The required component is an Agent Proxy, and one that you run yourself is called a self-hosted Agent Proxy.